**The log checks I found for MCP tunnels pipe into `grep`, and I'm in PowerShell. What do I run?**

Swap `grep` for `Select-String` and leave the rest alone. For the local Docker Compose stack of an MCP tunnel on Claude Platform (research preview), the Windows PowerShell sequence is:

```powershell
docker compose up -d
docker compose logs mcp-proxy | Select-String "route configured"
docker compose logs cloudflared | Select-String "Registered tunnel connection"
```

The first command starts the stack. The second searches the proxy's logs for its route, and the third searches the `cloudflared` logs for tunnel connections. On macOS or Linux, start with the same `docker compose up -d` and then check with:

```bash
docker compose logs mcp-proxy | grep "route configured"
docker compose logs cloudflared | grep "Registered tunnel connection"
```